**Opening a message thread with `create`**

`"thread": {"type": "create"}` goes on the first request of a message thread, the beta feature in which the Claude Messages API holds a conversation briefly. The rest of that request is what would be sent without a thread: the complete `messages`, along with `system` and `tools`. Include the beta header `message-threads-2026-08-12`.

```json
"thread": {"type": "create"}
```

The API then files the conversation, with Claude's reply included, under the `id` of the response. Later requests refer to that `id` to carry on. Storage is best-effort, so keep a local copy too.